**Context editing on the Claude API**

Context editing is a beta Claude API feature, enabled with the beta `context-management-2025-06-27`, that lets an application prune stale content from a conversation. A typical target is an old, bulky tool result that would otherwise linger through every turn of an agent loop. Two edits do the clearing: `clear_tool_uses`, which removes older tool results, and `clear_thinking`, which removes thinking blocks from prior turns. Each clear invalidates the prompt cache from the edited point forward.